`configs` is the list inside `agent_toolset_20260401`, the built-in toolset of an `anthropic_beta_agent` resource in the Anthropic Terraform provider (beta). Each element is an object keyed by the name of one built-in tool:

```hcl
agent_toolset_20260401 = {
  configs = [
    { web_search = { enabled = false } },
    { web_fetch = { enabled = false } },
  ]
}
```

The provider's Claude Managed Agents quickstart disables these two tools. Its environment uses limited networking with no `allowed_hosts`, and under that setting they would produce no search results and no pages.